**No plugin box on the PagerDuty connect form**

While connecting PagerDuty to Claude Tag, an admin may or may not see a box offering to include the PagerDuty plugin. When the box appears, it should stay selected, since the plugin is what tells Claude how to call the API. When it is missing, the plugin still has to be added, and the place for that is the **Skills and plugins** tab at https://claude.ai/admin-settings/claude-tag?access=plugins.